# Pre-upgrade checklist for self-hosted Claude Managed Agents on Kubernetes

Work through these items before you run `helm upgrade` on the charts.

**Will sandboxes pass their startup checks?** A sandbox, the pod that runs an agent's tools, refuses to start if it can connect to an address that should be blocked. In `closed` or `gateway` egress mode, test ahead of time. Choose a running sandbox pod where no session has executed a command, then repeat this for every address and port that your mode checks, such as `1.1.1.1` on 53, 80 and 443:

```bash
kubectl -n cma exec <pod-name> -c worker -- nc -z -w 3 <address> <port> && echo reachable
```

| Result | Meaning |
| --- | --- |
| `reachable` | The startup check would fail |
| Only an exit code from `kubectl` | The address is blocked |
| An error about the pod or `nc` | The test never ran |

**Do deleted sessions hold files you want?** Some earlier releases leave the volumes of deleted sessions in place. An upgrade from such a release erases those volumes permanently, so copy out what you need beforehand.

**Which Helm are you using?** On Google Kubernetes Engine (GKE) 1.36.3-gke.1767000 or later, Helm 4.0.0 through 4.1.0 should be avoided. The sandbox chart installs with them, yet a subsequent `helm upgrade` can be refused.

**Which GKE version is the cluster on?** The Agent Sandbox add-on, which supplies the sandbox controller on GKE, has a floor of 1.35.2-gke.1269000. Installs made on versions below 1.36.3-gke.1767000 rely on its `v1alpha1` API. For those, an automatic GKE upgrade is a separate risk from your own chart upgrade, because it can break the sandboxes.